**Q: I've piled up a lot of MCP servers on my machine over time and only have a few minutes. What's the one thing worth doing for security?**

Open your client's Model Context Protocol (MCP) configuration and audit the list. Remove every server you no longer use. For each one that remains, confirm two things: that you know where it comes from, and that its version is pinned.

This step comes first because the other defenses for local MCP servers build on knowing what you are actually running. Each local server is a process with your user account's access to files, environment variables and the network. Pinning has a limit, though: a server can still change its tool definitions after you approved it, and a pinned package does not cover that.